# Branching a Claude Code session

A session in the Claude Code CLI is a saved conversation tied to a project directory. Branching copies the conversation so far and moves you into the copy, while the original stays intact. It suits the moment when you want to try a different approach without losing the path you were on. Rewinding within a single session is a separate feature, called checkpointing.

Inside a session, the command is `/branch`, and it accepts an optional name:

```text
/branch try-streaming-approach
```

When no name is given, Claude Code names the new branch after the first prompt in the conversation.

The confirmation prints two session IDs, one for the branch you are now in and one for the original. The original is unchanged on disk and still has its row in the session picker, the interactive list of saved sessions. To go back, run `/resume <original-name>` or pass the original's ID to `/resume`.

What a branch inherits follows from how `/branch` works. It copies the transcript up to the point where you ran the command, then switches the running Claude Code process to write to that copy. Because the process is the same one, permission grants that you gave with "Allow for this session" still apply in the branch. Background subagents and background Bash commands that were in flight keep running, and their output appears in the new branch, not in the original session.

Forking into a separate process with the `--fork-session` command-line flag differs on permissions: the new process starts without the "Allow for this session" grants, and you approve them again there.